The RT (Request Tracker) MCP server, a plugin in the Claude marketplace, offers five tools for queues and users:

```
get_queue
list_queues
get_queue_fields
lookup_user
get_current_user
```

Three of the names refer to queues and two refer to users. Together they match the plugin's stated support for looking up queues and users on the live RT (Request Tracker) instance that Claude is connected to via the REST2 API.